Someone who wants Claude to pull both structured and unstructured data out of their Snowflake account can find a tool for that job in the Claude marketplace on claude.com. The entry is titled "Snowflake" and covers the Snowflake MCP server, which users can add to Claude. That the retrieval is secure and easy is a claim made by the marketplace listing itself.